Three employment decisions get a jurisdiction-aware review in Claude for Legal. A proposed termination is checked for risk flags specific to the jurisdiction by the Termination Reviewer. Offer letters and restrictive covenants go through the Hire Reviewer, which includes a jurisdiction check. A proposed engagement is measured against the controlling state test by the Worker Classification Screener. Anthropic's `employment-legal` plugin runs them with these commands, in the same order, and each result is a draft for a lawyer to verify:

```
/employment-legal:termination-review
/employment-legal:hiring-review
/employment-legal:worker-classification
```